Platform choice decides whether one contract blocks the beta Enterprise Frontier Safeguards (EFS). With Claude Models on Google Cloud (Anthropic managed), the contract by itself doesn't stop you from using EFS, while on two other platforms it excludes EFS. The contract in question is the Business Associate Agreement (BAA) with Anthropic, which HIPAA readiness depends on. Protected health information still can't be sent to an EFS workspace.